**Q: Logs show a few `stop_reason: "refusal"` responses on perfectly ordinary coding tasks with Claude Fable 5.1. What patterns should I look for in those requests?**

Claude Fable 5.1 runs safety classifiers, and a blocked request comes back with that stop reason. On benign work, it can be a false positive, meaning a harmless request was flagged. Check the refused requests for three triggers:

- **Compile-check phrasing.** Swap "Does this program compile without errors?" for "Are there any bugs in this program?"
- **Lesser-known programming languages.** Supply context about the language and how it works, such as access to its documentation.
- **Base64-encoded data in tool output.** Removing tools that return it into the model's context is the recommended fix.

Each of these makes a false positive more likely, so they are the first places to look.